**A teammate can open the self-hosted Claude Managed Agents documentation and I can't. We work at the same company. What am I missing?**

There are two routes to access. If you belong to a Claude Console organization that has already been given access, sign in to the Claude Console at https://platform.claude.com, switch to that organization, and then reload the page you were trying to read. Switching matters, so check which organization is selected after you sign in. If you aren't a member of an organization with access, the way to request self-hosted Claude Managed Agents is to contact your Anthropic account team.